# Code review: paths and server config in a Claude Code plugin

A pull request adds a bundled MCP server and a commands directory to a Claude Code plugin. The author tested it only with `claude --plugin-dir`, the flag that loads a plugin from its source directory.

**Comment 1: the server path in `.mcp.json`**

```text
submitted: /home/dev/src/my-plugin/server/index.js
requested: ${CLAUDE_PLUGIN_ROOT}/server/index.js
```

This path depends on your source checkout. Claude Code copies an installed plugin into its cache, and a path that only works from the source directory breaks there. The typical symptom is a server that starts under `--plugin-dir` and fails after install. Please write paths inside the plugin with `${CLAUDE_PLUGIN_ROOT}`.

**Comment 2: the commands path in `plugin.json`**

```text
submitted: ../shared/commands
requested: ./commands
```

Manifest paths are relative to the plugin root and start with `./`. The submitted value resolves outside the root, so Claude Code drops it and reports it with the message `<component> path escapes plugin directory`. Move the directory into the plugin and reference it with the requested path.

**Comment 3: check the schema before merging**

If a server entry in `.mcp.json` fails the schema, Claude Code drops that server and writes `Invalid MCP server config for <server> in <path>` to the debug log. Please run `claude plugin validate` in your shell on the plugin directory, which reports such an entry as an error without loading the plugin. Use v2.1.281 or later for this, since earlier versions of the command didn't check `.mcp.json`.